Merchants on Shoptet who want help auditing a storefront, working with product variants, reviewing checkout and shipping, or checking whether coupons are profitable have a plugin for it in the Claude marketplace. The same package also takes on opt-in capture, lifecycle email, Multishop, shopping feeds, and conversion testing. In total it holds ten Shoptet skills, and it is listed under the name Shoptet Sales & CRO Skills - Automations.app.